**Urgent fix, scan not done. Can an admin key push the version out anyway with the Claude Enterprise Plugins API?**

Not while content scanning is on. In that case `POST /v1/organizations/plugins/{plugin_id}` accepts only a version that members can be served. Any other version is rejected with `409 scan_pending` or `400 scan_failed`. The body can't carry an override either, since any field besides `served_version_id` returns `400`.

A `503` is a different situation. It usually signals a temporary failure, such as a scan result that is unavailable, so retry with backoff up to a limit you set. The served version might have changed after any `5xx`, so get the plugin and read `served_version_id` before you give up. If the `503` persists, choose another version or contact support.